The platform group at a port operator grants temporary access by ticket, and the ticket form asks which level is required and why. A developer installing a container-yard planning agent has to fill it in.

For the Kubernetes install of self-hosted Claude Managed Agents, the answer is cluster-admin rights or the equivalent. The reason is that the install creates namespaces, Roles, and a ClusterRoleBinding.

Two namespaces are made by hand: `cma-server` for the server and `cma` for the dispatcher and the sandbox pods. Each one gets the same pair of pod security labels right after it is created:

```bash
kubectl create namespace cma-server
kubectl label namespace cma-server pod-security.kubernetes.io/enforce=restricted pod-security.kubernetes.io/enforce-version=latest
kubectl create namespace cma
kubectl label namespace cma pod-security.kubernetes.io/enforce=restricted pod-security.kubernetes.io/enforce-version=latest
```